**Troubleshooting: web pages and web checks after the November 2026 Claude Desktop updates**

*A site that requires a client certificate stopped loading in the built-in browser or a preview pane.* This came from a breaking change in v5.11492.0 (2026-11-12). From that release the browser and the panes sent a certificate only to sites named in `builtinBrowserClientCertificateHosts`. The fix was to list the site there. When a proxy was the party requiring the certificate, the list needed the proxy as `host:port`, or `*` if the proxy asked during each site's own connection. A device with no device management could not list any site.

*The site was listed and still failed.* The list counted only when it came from machine-wide device management, and the app read it at launch. Values in a local configuration file or per-user Windows policy were ignored, as were values served by a bootstrap server or the Admin Console. A second key from that release, `enforceConsoleSignInOrgList`, had a similar restriction: only a device profile could supply it, and local-file, bootstrap-server and Admin Console values had no effect.

*A Code-tab preview page could not reach a host.* From v6.6395.0 (2026-11-17), `coworkEgressAllowedHosts` applied to preview pages while `builtinBrowserEnabled` was off. Any list other than `*` limited them to the listed hosts and loopback addresses. An empty list imposed this limit, whereas an unset list did not.

*`api.anthropic.com` was no longer shown as needed for the WebFetch domain check in Setup's Firewall allowlist.* This was expected from v6.6395.0 where `disabledBuiltinTools` listed `WebFetch`. Code sessions then skipped that domain check regardless of the value of `skipWebFetchPreflight`.